**Word documents in a house style**

Producing a Word file is a common document task, while following your company's proposal format is knowledge that only your organization has. Claude Managed Agents (beta) covers the first need with a pre-built Anthropic skill referenced by name, and similar ones exist for PowerPoint, Excel and PDF. The second need calls for a custom skill, created with the Skills API and referenced by its `skill_id`, with `version` optional. A Python `skills` list that combines them:

```python
skills=[
    {"type": "anthropic", "skill_id": "docx"},
    {"type": "custom", "skill_id": "skill_abc123"},
]
```